Your team's committed Claude Code configuration, `.claude/settings.json`, may pick a value you would like to change for yourself, such as `"model": "claude-sonnet-5"` when you prefer Opus. There is no need to edit the shared file or make a commit. An override saved in the project's personal file wins over the shared one and touches nobody else's sessions:

```json
{
  "model": "claude-opus-5-5"
}
```

The place for that override is `.claude/settings.local.json`, inside the project.